**Q: I handle IT for a small charity, and our one developer wants Claude Code. I believe it's part of the nonprofit Team plan, not an extra. Have I got that right? And what else is in there?**

You have it right. The Team plan of Claude for Nonprofits includes both Claude and Claude Code, Anthropic's coding tool. It also comes with the Claude for Nonprofits skills already installed, nonprofit plugins, and file creation for docs, slides, spreadsheets and PDFs. On the administrative side, the plan provides single sign-on (SSO) and domain capture, plus central billing and administration. Nonprofit guides and docs round out the list. The Team plan is for organizations purchasing 2 to 150 seats.